# Troubleshooting: resources on a self-hosted scheduled deployment

This entry covers Claude Managed Agents scheduled deployments (beta). A deployment packages what each cron-fired session needs: an agent, an environment, optional files, GitHub repositories, memory stores and vaults, together with a `schedule` and the `initial_events` that begin every run. Which optional resources are usable depends on whether the environment is cloud or self-hosted.

**Symptom: the Console deployment form shows no memory store choice for a self-hosted environment.**
The form doesn't offer memory stores for self-hosted environments, although the combination is supported. Attach the `memory_store` resource through the API or an SDK.

**Symptom: a memory store is planned for a self-hosted deployment that has no SDK worker.**
Memory stores on self-hosted environments come with a condition: an SDK worker is required. Set one up for the environment that the deployment targets.

**Symptom: the design attaches a file or a GitHub repository to a self-hosted deployment.**
The `file` and `github_repository` resource types need a cloud environment. To use either one, point the deployment's `environment_id` at a cloud environment.

**Symptom: after moving from the Console to raw HTTP, the request has no beta header.**
Scheduled deployments require this header:

```
anthropic-beta: managed-agents-2026-04-01
```

Hand-written requests have to include it. SDK users can skip the step, because calls made through `client.beta.deployments.*` or `client.beta.deployment_runs.*` get the header automatically.

| Resource type | On a self-hosted environment |
|---|---|
| `memory_store` | Allowed with an SDK worker; attach by API or SDK |
| `file` | Needs a cloud environment |
| `github_repository` | Needs a cloud environment |